Sometimes the invoice-matching agent at a bookkeeping startup returns the wrong vendor. Nobody can say whether the lookup function failed or Claude misread its result, because the code's errors and the model's calls are logged separately.

OpenTelemetry tracing records both as spans, the individual steps in a request's trace. Two partner platforms fit the job. Sentry is for debugging broken code and misbehaving agents. Pydantic Logfire offers production-grade AI and general observability.

The lookup is a client tool run by the Anthropic SDK's tool runner, and only SDK tracing captures those, so the developer registers a tracer provider. Adding Sentry or Logfire as an API destination, in the Claude Console or with the Admin API and with Admin permission, also shows each model run. Setting the SDK's content mode to `content` instead of the default `metadata_only` includes prompts and responses, which the platform stores under its own access and retention settings.